A language-tutoring service shows Claude's reply to the learner as it arrives, then stores the full reply in the lesson history. Its developer wrote code that stitches event fragments back into a message-shaped object, and it keeps needing fixes.

The Anthropic TypeScript SDK already does this assembly. After streaming from the Claude API with `client.messages.stream()`, calling `await stream.finalMessage()` returns the complete `Anthropic.Message` object.

```typescript
const stream = client.messages.stream({
  model: "claude-opus-5-6",
  max_tokens: 64000,
  messages: [{ role: "user", content: "Correct my Spanish paragraph" }],
});

for await (const event of stream) {
  // Show events to the learner...
}

const finalMessage = await stream.finalMessage();
console.log(`Tokens used: ${finalMessage.usage.output_tokens}`);
```

The learner still gets live output from the loop, and the history table gets a whole message, usage included. The hand-written reassembly code can be deleted.